Five MCP tools are devoted to ticket comments, covering their creation, update, retrieval and deletion:

```
createTicketComment
updateTicketComment
getTicketComments
getTicketComment
deleteTicketComment
```

Two of the five get comments, and the others each perform one kind of change. Claude gains these tools through the Zoho Desk plugin, the Claude marketplace listing for customer support automation in Zoho Desk.